**To-dos buried in long email threads**

Requests such as "please send the draft by Friday" keep slipping past Jun, a project coordinator who flags emails as a makeshift to-do list. The Task Board example for the TypeScript email agent demo in `anthropics/claude-agent-sdk-demos` addresses this situation. It appears in the demo's UI State and Components Specification, a design spec to build from rather than a record of shipped behavior.

Tasks are kept in persistent UI state with the ID `task_board`, which begins as:

```typescript
{ tasks: [], columns: { todo: [], in_progress: [], done: [] } }
```

The listener `task-extractor-listener.ts`, a script that updates state from emails, extracts tasks from messages with action items. Jun could view the same data as a drag-and-drop Kanban board (`task-kanban.tsx`), an Eisenhower matrix (`task-priority-matrix.tsx`) or a Gantt-style timeline (`task-timeline.tsx`). Four actions change it: `create-task.ts` creates a task, `update-task-status.ts` moves one between columns, `set-task-priority.ts` changes priority, and `complete-task.ts` marks it done.